A verification request to Claude in Claude.ai should state why the user is examining the paper. Along with uploading the manuscript and its supplementary data files, the user describes the motive in a sentence. Two examples are "I'm considering citing this extensively" and "these results seem surprising and I want to understand them better". Claude then helps the user check the work and build critical analysis skills.